**What has to be true on my side before I'm allowed to offer Linked billing?**

There are two prerequisites. First, your own Claude organization must pay Anthropic directly, through either prepaid credits or invoiced billing. That holds even though the point of the feature is having customers pay for their usage through their own Claude organizations. Second, you need an OAuth app registered for your product. Linked billing belongs to Claude Platform OAuth, and the OAuth app is what each customer approves when they link their organization to you. Both Claude Platform OAuth and Linked billing are in beta on the Claude API, so endpoints, parameters, and behavior can still change.